An IT administrator at an energy investment fund keeps an inventory of every integration staff add to Claude, and for each one she records the exact names of the tools it exposes. A colleague has asked to add the integration that reaches the fund's Rystad Energy data.

That integration is Rystad Energy - Ask Data, a plugin in the Claude marketplace that connects Claude to Rystad's data cubes, its proprietary datasets such as UCube and PowerCube. The plugin's listing names two tools, and those are the entries for her inventory:

```
cube_search
get_cube_data
```

Alongside the names `cube_search` and `get_cube_data`, she can note what the plugin does overall. It finds which cubes in the subscription can answer a question, queries a cube and returns the figures, and operates as a read-only connector.